**Claude for Government**

Claude for Government is how an agency sets up and manages Claude. It includes administration of tenants, organizations, seats, and credits. Access is arranged by the agency's administrators, which means a Claude for Government user doesn't need to create an account, unlike someone who registers individually at claude.ai.